**`errorMessages` and `toolErrorMessages` in MCP Inspector load tests**

`errorMessages` groups the messages thrown during an MCP Inspector load test by how often each occurred. Only the first ten distinct messages are kept, and any further ones are counted under `(other)`. `toolErrorMessages` applies the same grouping to results marked `isError`, taking the first text block of each result and cutting it to 200 characters. If every call in a run returned `rate limited`, that text shows up there.

```json
{
  "errorMessages": [{ "message": "Request timed out", "count": 23 }],
  "toolErrorMessages": []
}
```